Some jobs need bigger hardware than the machine where the session is running. A lab has four places to send them: its own GPU box, an SSH host, a SLURM cluster or a serverless GPU account. Anthropic's Claude Science app dispatches the job to any of these without leaving the session, and for a cluster running the SLURM scheduler it detects SLURM automatically and writes the batch directives itself.